**Checking AI against a subject you can verify**

To get a personal gut check on AI's strong and weak points, a teacher needs a subject where any mistake would be obvious right away. With that subject chosen, the teacher starts a conversation with Claude and tries three short probes. One looks at versatility, one looks for hallucination (for example, resources that don't exist), and one covers the knowledge cutoff together with reasoning. Claude Academy calls this activity "Testing the edges" and includes it in the course AI Fluency for K-12 Educators.